Gym members text a workout assistant between sets. Most messages are quick ("done, next?"), a few ask for a twelve-week plan around an old knee problem, and each request starts with the same fairly short block of coaching rules. The developer, on Claude Opus 4.7, wants that block cached and less reasoning spent on trivial replies.

Claude Opus 4.8 launched on May 28, 2026, with a change for each concern. Its minimum cacheable prompt length for prompt caching was 1,024 tokens, lower than on Claude Opus 4.7, so a rules block of at least that length qualified.

With adaptive thinking enabled, Claude Opus 4.8 also triggered reasoning only when a turn needed it. That reduced wasted thinking tokens compared with Claude Opus 4.7 at the same effort level.